If the Anthropic Terraform provider stops on Claude Managed Agents on Amazon Bedrock even though your AWS credentials match `aws_account_id`, look at the environment for an Amazon Bedrock API key. Claude Managed Agents doesn't take that kind of key, and with `platform = "bedrock"` the provider refuses to continue while the variable is set. A shell used for other Amazon Bedrock work might still export it. The variable to unset is `AWS_BEARER_TOKEN_BEDROCK`.